A portfolio manager reviewing a draft peer table sees room for more ratios and wonders which extras would earn their place. In Anthropic's financial-services GitHub repository, the market-researcher plugin's comps-analysis skill ties each optional valuation metric to a context:

- FCF Yield (free cash flow / Market Cap) for cash-focused analysis
- PEG Ratio (P/E / Growth Rate) for growth companies
- Price/Book (market value vs. book value) for asset-heavy businesses
- ROE/ROA (return metrics) for profitability comparison
- Revenue/EBITDA CAGR (historical growth rates) for trend analysis
- Asset Turnover (Revenue/Assets) for operational efficiency
- Debt/Equity (leverage) for capital structure analysis

If the manager's peers are asset-heavy, Price/Book fits; if they are growth companies, the PEG Ratio does. The skill's key principle for Claude caps the selection: "Include 3-5 core multiples that matter for your industry. Don't include every possible metric just because you can."